`nullable` is an example of a nonstandard schema keyword to remove from output schemas and strict tools before you run them on Claude Opus 5.6. Code that uses structured outputs or strict tools should also handle output that fails its schema. Both steps apply from Claude Opus 5.5, 5, 4.8, 4.7, 4.6, 4.5, 4.1, Claude Sonnet 5.5, or Claude Sonnet 5. Messages API code from Claude Opus 4.5 or 4.1 additionally replaces `output_format` with `output_config.format` (Ruby: `output_config.format_`; Java, PHP: `outputConfig.format`; C#, Go: `OutputConfig.Format`).